**Questions and answers: retrieving an organization's activity summaries with the Claude API**

*Which endpoint reports on activity across an organization over a span of dates?*

In the Claude API's organization analytics, that job belongs to Get Activity Summaries. A request to it returns activity summaries that are organization-wide and that cover a date range.

*How is the endpoint addressed?*

A client sends a GET request to the path `/v1/organizations/analytics/summaries`. Written with the method first, the endpoint looks like this:

```
GET /v1/organizations/analytics/summaries
```

*How wide is the view that it gives?*

The documented scope is the entire organization. Anthropic's wording for this is "organization-wide."

*What period do the summaries cover?*

They cover a date range, meaning a span of dates. A developer who wants an overview of what happened across the organization during a given period would call this endpoint for it.

*Under what names does it appear in the documentation?*

The page on platform.claude.com is titled "Summaries," and the heading for the operation reads "Get Activity Summaries." The last segment of the path, `summaries`, matches the page title and follows `analytics`, which in turn follows `/v1/organizations`.